Release notes writer is among the agent ideas that the Agent SDK workshop (anthropics/agent-sdk-workshop) suggests for its existing tool library. The agent reads the changelog and writes human-readable notes. The tool categories it relies on are `code` and `knowledge`, and the sub-agents mapped to it are `summarizer` and `writer`. It can be built without adding a tool.